Mei-Ling, a computer science student, got the example project running on her Android phone in an afternoon. When she moved the same meeting code into her capstone app, it stopped working, and she wants to know where the two projects differ.

The Android troubleshooting guide in the partner-built Zoom plugin for Claude (GitHub repository anthropics/knowledge-work-plugins) lists this Zoom Meeting SDK problem as "Works in sample, fails in app." It recommends three steps:

- Compare the manifest permissions and the ProGuard/R8 rules.
- Compare the Gradle dependency graph, looking for collisions.
- Confirm lifecycle ownership, including how Activity recreation is handled.

The first two steps are comparisons, and Mei-Ling already has a working sample to set beside her failing app. She can go through permissions, rules and dependencies in both projects, then check which part of her app owns the lifecycle when an Activity is recreated.